**Unified Claude for Code-only organizations (Enterprise Admin Console)**

Unified Claude combines chats and longer tasks and is on by default in current versions of Claude Desktop, but it stays off for Code-only organizations. If only Code was on, with chats and tasks turned off, and the **Unified Claude** switch in the Enterprise Admin Console hasn't been saved, members keep only Code. The console keeps Unified Claude off for them, with no end date. You don't need to do anything.